A student building an Android tutoring app with live video opens the Zoom Video SDK reference and cannot tell which parts deserve study first. The API is large, and her semester is short.

A shortlist exists in the partner-built Zoom plugin for Claude, which lives in Anthropic's knowledge-work-plugins GitHub repository. Inside its video-sdk skill, the Android reference map names five API areas of the Zoom Video SDK for Android to focus on:

1. Session lifecycle and join context
2. Audio/video helpers
3. Participant/user helpers
4. Share/chat/command channels
5. Raw data interfaces and delegates

The map's crawl summary records 650 reference pages, so five headings are a much smaller starting point. She can work through them one by one, looking up each in the API surface index at https://marketplacefront.zoom.us/sdk/custom/android/index.html.